Up to 10,000 rows, a dataset can go inside the dashboard's HTML file, though the range splits at 1,000. Below that mark the advice is "Embed directly in HTML. Full interactivity." From 1,000 to 10,000 rows it reads "Embed in HTML. May need to pre-aggregate for charts." An 800-row CSV file therefore falls in the first tier and a 5,000-row query result in the second. These are the two smallest tiers in the data size guidelines of `/build-dashboard`, a skill in Anthropic's Data Analyst plugin.